After a run of `wsl --shutdown`, a physics student's browser link to the Linux version of the Claude Science app went dead. She was running it under Windows Subsystem for Linux (WSL), and Claude Science stops when WSL shuts down.

When the link stops working, `claude-science status` shows whether the app is running. If it is, `claude-science url` prints a fresh link to open in a Windows browser. If it has stopped, she starts it again in the Ubuntu terminal:

```bash
claude-science serve --port 8765 --no-browser
```

Two errors have matching fixes. `daemon already running` means the app is already up, so `claude-science url` supplies the link. `port 8765 is already in use` means another program or another copy has that port, so she picks a different one, such as `--port 8080`.

The standalone app has closed; access ended December 16, 2026 (January 8, 2027 for Enterprise).